An ecology graduate student has one large table of field measurements that he wants analyzed on Monday, charted on Wednesday and revisited the following week. Sending the same file again each time seems wasteful to him.

On May 22, 2025, Anthropic said that the Files API, which stores documents uploaded once for repeated reference, would integrate with the code execution tool, which lets Claude run Python in a sandbox. Both were beta features of the Anthropic API, announced alongside Claude Opus 4 and Sonnet 4. With the integration, Claude could access and process uploaded files directly during code execution and produce files such as charts and graphs as part of its response. Anthropic's description matches the student's plan: upload a dataset through the Files API once, then have Claude analyze it across multiple sessions without re-uploading.